Cyclists enter their body measurements into a bike-fitting app, and a backend worker makes one ordinary, non-streamed call to Claude for saddle and handlebar advice. The developer wants short descriptions of Claude's current step for the waiting screen. He added the beta header and the display setting, yet the finished responses contain no such lines.

He enabled thinking titles, the Messages API beta that reports what Claude is working on in short status lines. Titles are delivered only on a streamed request. When a request can't get titles, and a non-streaming request is one such case, the API treats `display: "titles"` as `"omitted"`.

The worker has to stream. In the Python SDK, that means calling `client.beta.messages.stream(...)` with `betas=["thinking-display-titles-2026-12-01"]` and `thinking={"type": "adaptive", "display": "titles"}`, then forwarding the `thinking` events to the waiting screen as they arrive.